Three calls move a file from a Claude Managed Agents (beta) session to your machine in Python: find it, fetch it, save it. Finding it means filtering the Files API list by session, which requires the beta header:

```python
files = client.beta.files.list(
    scope_id="sesn_abc123",
    betas=["managed-agents-2026-04-01"],
)
for file in files:
    print(file.id, file.filename)

content = client.files.download(files.data[0].id)
content.write_to_file("output.txt")
```

Note the change of namespace. Only the listing goes through `client.beta.files`, whereas the download, like an upload, uses plain `client.files`.